**What Claude Code's Google Vertex AI wizard does**

The Google Vertex AI login wizard sets up Claude Code for Google Cloud's Agent Platform (the Google managed service). Once it has your credentials, project ID and region, it verifies which Claude models the Google Cloud project can invoke and lets you pin them. The wizard then saves the result to your user settings file. Because the configuration is stored there, you don't need to export environment variables yourself.